`/search-company-knowledge` is a skill in Atlassian MCP, a plugin that connects Claude Code to Atlassian Cloud products. Its job is to query an organization's internal documentation. The plugin's Claude marketplace listing offers a related example prompt for this kind of lookup: "Search our Confluence for documentation about the authentication system".

```
/search-company-knowledge
```